The first artifact of an MVP (minimum viable product) build, relied on by all later Claude Code sessions, can be produced in a conversation with Claude. The founder states the product's core problem, its users and the realistic scale for the next six months, and requests help settling architectural principles, dependencies to avoid and tradeoffs knowingly accepted at this stage. Saved as one or more CLAUDE.md markdown files, the result is the architectural context document. Anthropic's Founder's Playbook presents these steps as an exercise to complete before opening Claude Code.